GitLab is available to buy through the Claude Marketplace, where its listing carries a "Request to buy" option. An organization that has an existing Anthropic commitment can apply that commitment to the purchase. The listing invites prospective buyers to contact the team to find the right path for their organization.